**Q: My MCP server already addresses everything with its own URI scheme. Do I have to switch to skill:// to serve Agent Skills?**

You don't. SEP-2640, the Model Context Protocol (MCP) Skills Extension proposal (created 2026-04-23, Final), says servers SHOULD use `skill://`, but a server MAY serve skills under a scheme native to its domain, for example:

```
github://owner/repo/skills/refunds/SKILL.md
```

No scheme is privileged, and the structural rules hold whichever one you pick. The path to the skill's directory must still end in the skill's name (`refunds` here), and `SKILL.md` must still appear explicitly in the URI. The `skills/list` method, which enumerates the skills a server serves, covers them regardless of scheme.